**Blocked scan while setting up a plugin release pipeline: how do I switch versions?**

*Midway through setup with the Claude Plugins API, the version I wanted served is blocked.*

Be careful with uploads: if the plugin isn't yet pinned to a chosen version, members can lose it after one. Take the first case that fits:

1. Another stored version has the content you want. Check that version's content scan.
2. The plugin is unpinned and its served version (what members receive) isn't withheld. Complete setup with the served version, then upload the new one as a regular build.
3. Otherwise, upload a new version and check its scan. If the result is the same and you have nothing left to change, contact support instead of uploading again.

The version you move to becomes the one you want served.